A Blocked channel pattern, found in Claude Tag's Advanced settings, keeps Claude Tag out of every matching Slack channel even if someone invites it, so a channel can be closed off ahead of time. For a single channel, its own `Enable Claude Tag in this channel` switch does the same thing. On a Team plan, blocked channel patterns are also the fence for confining Claude Tag to chosen channels.